**Choosing between two evals: one gives only a final score per case, while the other also exposes tool-call traces. Does the difference matter for tuning?**

It does, and the one with traces is preferable. When hill-climbing a Claude-powered app (repeatedly editing it and re-running a fixed eval), favor an eval with an inspectable mechanism, where you can see why a variant won. A tool-call trace gives you that view, and so does an artifact that the agent wrote and later reused. A score-only eval leaves you with a black-box delta. You can't attribute that delta to a cause, and it may not generalize beyond the cases it appeared on.